The synchronous Messages API caps Claude Opus 4.6 at 128K output tokens. That number is not the model's ceiling everywhere: the Message Batches API permits up to 300K output tokens from Claude Opus 4.6 when the request carries this beta header:

```
output-300k-2026-03-24
```

The larger limit is a beta capability, and it belongs to batch processing. Synchronous calls remain subject to the 128K figure.